# Sequence: from a control deficiency to a re-test

The audit-support skill in Anthropic's finance plugin guides SOX 404 work once a control deficiency has been found. Its guidance can be read as three stages. The skill does not provide audit or legal advice.

**Stage 1: Aggregate.** A deficiency that is not significant individually may be significant in combination with others. Identify all deficiencies that share a process or affect the same assertion, and evaluate whether their combined effect could produce a material misstatement. Consider whether deficiencies in compensating controls make other deficiencies worse. Record the aggregation analysis and conclusion.

**Stage 2: Check for a material weakness.** That label applies when one deficiency, or several combined, creates a reasonable possibility that a material misstatement of the financial statements will not be prevented or detected on a timely basis. The skill's indicators are:
- Fraud of any magnitude by senior management has been identified.
- Previously issued financial statements were restated to correct a material error.
- The auditor identified a material misstatement that company controls would not have detected.
- The audit committee's oversight of financial reporting is ineffective.
- A pervasive control (entity-level or IT general control) has a deficiency affecting multiple processes.

**Stage 3: Remediate each identified deficiency.** Five elements apply:
1. Root cause analysis asks why the control failed, whether through a design gap, execution failure, staffing, training or a system issue.
2. The remediation plan lists specific fixes, such as redesign, additional training, system enhancement or added review.
3. The timeline gives a target completion date.
4. The owner is the person responsible for implementation.
5. Validation states how and when the remediated control will be re-tested to confirm effectiveness.